**400 error when deleting an organization invite**

*I tried to revoke someone's access by deleting the invite I sent them through the Claude Admin API. Got a 400. Shouldn't removing the invite kick them out?*

Deleting an accepted invite returns a 400, because the person is already a member of the organization. Check that the invite is still pending before you delete it. In the Python SDK (`anthropic>=1.1.0`):

```python
if client.beta.organization.invites.retrieve(invite.id).status == "pending":
    client.beta.organization.invites.delete(invite.id)
else:
    print(f"{invite.email} joined the organization, offboard them with users.remove()")
```

Someone who has already joined is offboarded with `users.remove()` instead. Don't confuse that with `workspaces.members.remove()`, which drops a person from one workspace and leaves their organization membership untouched.